Users who receive a TRES Finance report recommendation may want to refer to that report in the API or wire it into an automation. To make this possible, the tres-report-advisor skill in the TRES Finance plugin for Claude Code gives Claude a standing instruction that applies to every recommendation: state the report's `exportType`, the value that the `availableReportTypes` call of the TRES MCP GraphQL API provides alongside `entitiesType`.